# From Claude Console settings to Admin API fields

Administrators who first set up customer-owned storage in the Claude Console can script the same choices. Customer-owned storage belongs to Enterprise Frontier Safeguards (EFS, beta) and places a workspace's Sealed Safety Data in your own bucket. In the Admin API, the choices live in a workspace's `inference_data_privacy` object.

| Claude Console | Field in `inference_data_privacy` |
| --- | --- |
| **Sealed Safety Data storage** | `safeguards_storage` |
| **Safety Case and Transcript storage** | `transcripts_storage` |
| Anthropic Human Review, which saving turns off | `human_review` |

The third row hides a difference. Saving a bucket in the Console turns Anthropic Human Review off, but an API attach alone doesn't. If the review is on, the request fails with `human_review_on_with_external_storage`, and the remedy is `human_review` with type `disabled` in that same request. `transcripts_storage_required` is fixed in a similar way, by adding `transcripts_storage`. Attach and Create Workspace requests can both return these codes.

`transcripts_storage` takes type `external` and the ID already used for `safeguards_storage`, and the bucket must be one that can receive Transcripts and Safety Cases. Both storage fields can travel together, and Anthropic stops the entire request if either one fails a check.

The object isn't limited to updates. Sent in a Create Workspace request, it produces a workspace that has the bucket attached and uses EFS, even when the organization has Legacy Zero Data Retention. Java and PHP call it `inferenceDataPrivacy`, while C# and Go use `InferenceDataPrivacy`. The attach still takes time to take effect, and `workspace_created_incomplete` means that the workspace exists and the request must not be repeated.

Beyond these per-workspace settings, an organization can use a policy for new workspaces to require customer-owned storage for each new workspace that keeps Sealed Safety Data.